**Usage and Cost Analytics API: revisions and empty responses**

The Usage and Cost Analytics API (beta) reports Claude usage and cost values that can still change after you fetch them. No fixed date exists after which a month's values count as final. The API also has a specific form for a range it can't yet report on: when no data is available for any part of the requested range, `data` is an empty list and the freshness timestamp `data_refreshed_at` is `null`.